**`main()` in the Zoom plugin's complete Windows SDK example**

The `main()` function of the complete C++ example in the Zoom plugin's Windows message loop guide (anthropics/knowledge-work-plugins) sets `InitParam.strWebDomain` to `L"https://zoom.us"` and calls `InitSDK(initParam)`, then `CreateAuthService(&authService)`. It authenticates while processing Windows messages, runs a main message loop, and ends with `CleanUPSDK()`. Among its headers are `<windows.h>`, `<zoom_sdk.h>` and `<auth_service_interface.h>`, and it uses `ZOOM_SDK_NAMESPACE`.

```cpp
#include <windows.h>
#include <zoom_sdk.h>
#include <auth_service_interface.h>

using namespace ZOOM_SDK_NAMESPACE;

// inside main()
InitParam initParam;
initParam.strWebDomain = L"https://zoom.us";
InitSDK(initParam);

IAuthService* authService = nullptr;
CreateAuthService(&authService);
```